**How long does code execution container data last?**

*When Claude runs code on a CSV I upload, where does that happen, and how long does the data stick around? Is it only the upload that's kept?*

The Claude API's code execution tool runs in server-side sandbox containers, and container data is retained for up to 30 days. That covers more than your CSV. Execution artifacts, uploaded files and outputs are all included, because the retention period applies to all data processed within the container environment.

One category follows a different rule: files that code execution creates in the Files API, the API for uploading and downloading files, persist until you delete them.